Claude Haiku 5.5 counts tokens differently from Claude Haiku 4.5. It runs on the newer tokenizer, the component that splits text into tokens, which Claude 4.7 and later models also use. Given identical input text, Claude Haiku 5.5 reports about 30 percent more tokens than its predecessor. As a rough illustration, a document that measured 10,000 tokens on Claude Haiku 4.5 would land near 13,000. The exact increase varies with the content, so the real number can sit above or below that estimate.